`getInMeetingAICompanionController()` is the method in the Zoom Meeting SDK for Android that returns an `InMeetingAICompanionController`, the object used to check AI Companion status and available features. It is called on an `InMeetingService`, which comes from `ZoomSDK.getInstance().getInMeetingService()`. The partner-built Zoom plugin for Claude shows the sequence in Java, with the `us.zoom.sdk.*` import:

```java
import us.zoom.sdk.*;

// Get AI Companion controller
InMeetingService inMeetingService = ZoomSDK.getInstance().getInMeetingService();
InMeetingAICompanionController aiController = inMeetingService.getInMeetingAICompanionController();
```